**Questions about MCP authentication in multiagent Managed Agents sessions**

These answers concern Claude Managed Agents, which is in beta. A vault holds the credentials used to authenticate to MCP servers, and a thread is one agent's isolated event stream within a session.

*Do I attach a vault to each subagent?*
No. You pass `vault_ids` once, when creating the session, and the credentials serve every thread. Include one for each MCP server used by any agent in the session.

*How do I give a subagent GitHub access without giving it to the lead?*
With the Python SDK, declare the server and its toolset only on the subagent:

```python
research_agent = client.beta.agents.create(
    name="researcher",
    model="claude-haiku-5-5",
    mcp_servers=[
        {"type": "url", "name": "github", "url": "https://api.githubcopilot.com/mcp/"},
    ],
    tools=[{"type": "mcp_toolset", "mcp_server_name": "github"}],
)
```

List `{"type": "agent", "id": research_agent.id}` in the lead's `subagents.predefined_agents` under the `multiagent_20261001` type (not offered on Amazon Bedrock), then create the session with `vault_ids=[vault.id]`.

*The server is declared, yet calls fail to authenticate. What should I check?*
Verify that the credential's `mcp_server_url` and the agent's `mcp_servers[].url` identify the same server.

*Must the two URLs be identical strings?*
They are normalized first. Scheme and host become lowercase, and default ports and trailing slashes are removed.

| Difference between the URLs | Result |
| --- | --- |
| Host casing | Match |
| Default port | Match |
| Trailing slash | Match |
| Path | No match |
| Subdomain | No match |
| Non-default port | No match |